Before the morning stand-up, a lead programmer at a point-of-sale software vendor copies coding activity into a chat message by hand. She would rather have a shell command return a day's figures. Her company uses the Claude Platform, so the Claude Code Analytics API fits: it reports daily Claude Code metrics for each user, such as sessions and commits.

The endpoint is `https://api.anthropic.com/v1/organizations/usage_report/claude_code`, and the date goes in the `starting_at` query parameter. This cURL request sends two headers, the API version and a Console Admin API key held in `ANTHROPIC_ADMIN_KEY`:

```bash
curl "https://api.anthropic.com/v1/organizations/usage_report/claude_code?starting_at=2025-09-08" \
  -H "anthropic-version: 2026-10-21" \
  -H "x-api-key: $ANTHROPIC_ADMIN_KEY"
```

An organization admin creates that key in the Claude Console, and the organization needs access to the Admin API.